**Works on my laptop, but the deployed service says it can't find the Claude Code CLI at startup. I'm using the Claude Agent SDK. What gives?**

The cause depends on the language. The Claude Agent SDK spawns a `claude` CLI subprocess, so your application must be able to locate that program. With the Python SDK, the container or service manager runs your application with a different `PATH` than your shell, which hides an install that works locally. With the TypeScript SDK there are two candidates: the image build skipped the SDK's optional dependencies, or `pathToClaudeCodeExecutable` points at a file that doesn't exist in the image.